**When setup in Claude Code is worth the effort**

Some facts about a project are invisible in its code: how deploys happen when only one person knows the steps, which file is off limits for reading, which check decides that work is finished, how much may be spent. No default can know these things, so they are the places where configuring Claude Code repays the effort. Outside such cases, setup is mostly unnecessary, because Claude Code is built to handle a plain opening prompt in a new session correctly most of the time.